**Q: Endpoint security is blocking Claude Code on our Macs. What should I allowlist?**

Allowlist Claude Code by its Team ID and its signing identifier, so that the rule keeps matching after an update. On macOS the values are:

* **Team ID**: `Q6L2SF6YDW`
* **Signing identifier**: `com.anthropic.claude-code`

These two values cover both the Claude Code CLI and the binary bundled in the Claude Code VS Code extension, since both are signed with them. Developers who work in the terminal and developers who work in VS Code are therefore matched by the same values.

Note that the Team ID is not unique to Claude Code. Other Anthropic apps, such as Claude Desktop, are signed with `Q6L2SF6YDW` as well.